"Can you bring it back from the trash?" a curator asks, a day after a museum's exhibit-label plugin was removed by a maintenance script. The developer had assumed that removal worked like an archive.

The script called `DELETE /v1/organizations/plugins/{plugin_id}` in the Plugins API, which serves Claude Enterprise organizations only and accepts an Enterprise Admin API key with the `write:plugins` scope for this call. That delete is permanent and cannot be undone. It has the same effect as an administrator's delete in claude.ai.

By the time the call returns, the plugin, all of its versions and their files have disappeared from every read, and members are no longer served the plugin. The API also offers no narrower option that deletes one version alone. When staff might want an organization-owned plugin again, withhold it through its installation settings, using the value `not_available`, and leave the plugin stored.